**Q: We're on Claude Enterprise and I figured Whiteboards would be switched on automatically, like it was for my friend's company on a Team plan. Shouldn't it be?**

No, the default differs by plan. Claude Whiteboards, the beta shared board for brainstorming with Claude that Anthropic announced on November 10, 2026, is on by default on Team plans, which matches what your friend saw. On Enterprise plans it stays off until an admin turns it on. The admin does that in Organization settings > Artifacts, so ask an admin at your organization to enable Claude Whiteboards there.